Your endpoint configuration, custom headers and signing secret survive either way of turning off Inference hooks in Claude Enterprise. One way, switching off **Enforce verdicts**, leaves the settings page usable. The other halts every check and also makes the settings unavailable. Reversing that second option clears any tripped circuit breaker, yet inspection doesn't restart, since **Enforce verdicts** is forced off and needs turning on again. That second option is the **Allow for your organization** switch in **Data and privacy** settings.